**`docs/safety.md` in the commerce-agents repository**

`docs/safety.md` lists each enforced rule of Anthropic's Claude Commerce Agents with its module and the paths it covers, along with what a deployment adds first. Fencing, provenance gates, caps, memory validation and the merchant approval gate execute inside the tool call, so they hold on the Messages API, the Agent SDK and Managed Agents alike. The analysis budgets and memory extraction are runtime features instead. Two cautions apply to the demo code: the examples have no authentication, and the MCP servers bind to loopback.